Semantic search captures meaning and paraphrases but can miss exact keywords, while BM25 keyword ranking catches function names and specific phrases. The Claude Cookbook's contextual retrieval guide from September 13, 2024 blends the two in Python, giving 80% of the weight to `ContextualVectorDB` semantic results and 20% to Elasticsearch BM25 results by default. Those values are a starting point to experiment with. A caller changes them through the `semantic_weight` and `bm25_weight` arguments of `retrieve_advanced`:

```python
final_results, semantic_count, bm25_count = retrieve_advanced(
    query, db, es_bm25, k, semantic_weight=0.7, bm25_weight=0.3
)
```